Some nested attributes in the Anthropic Terraform provider's schema for a Claude Tag Slack channel have no fields documented beneath them. Among them are the four reply mode options under `settings.reply_mode`, shown below. Two settings levels, `default` and `slack_default`, are likewise documented without fields under both `sources.enabled` and `sources.environment_id`. All of them are part of the `anthropic_beta_claude_tag_slack_channel` data source in the public beta provider.

```text
settings.reply_mode.always_awake
settings.reply_mode.automatic
settings.reply_mode.mention_only
settings.reply_mode.thread
```